**Getting valid tunnel certificates without your own PKI**

Teams that do not issue certificates from their own PKI can skip checking extensions and key sizes by hand for a Claude Platform MCP tunnel (research preview). In that case the server certificate lasts 90 days, uses a 4096-bit RSA key and has a wildcard SAN (Subject Alternative Name), and the certificate authority (CA) lasts 5 years with an ECDSA P-256 key. Both come from the setup component, which creates them already meeting the tunnel's requirements.